The Teable plugin for Claude, which is made by Teable and used to work with Teable projects, appears in the Claude marketplace under two categories: Code and Databases. Its developer tier is Verified. That tier describes the developer: verified plugins come from developers whose identity Anthropic has verified.